The Claude API's List Federation Rule Workspaces endpoint, a beta operation that lists the workspaces where a federation rule is enabled, defines two optional request headers. `anthropic-version` takes a string, for example `anthropic-version: 2026-10-21`. `anthropic-beta` takes an array of `AnthropicBeta` values. Separately from these two, the request must be authenticated with an OAuth access token that has the `org:admin` scope.